The bill for a screenwriting assistant looked higher than its owner expected after she added an extra backup model for scenes that Claude declined. She also wants a quick way to switch backups off in staging.

Both questions concern the fallback list of the beta client-side refusal fallback middleware. Every SDK that has the middleware takes this list, and it has no default. Each item is shaped like an entry of the `fallbacks` request parameter, and the entries are tried in order after a `stop_reason: "refusal"`.

The list has no length limit and accepts any model. However, only the permitted fallback models earn fallback credit. A model outside that set still answers, but at the normal price with no credit, so she should check whether her new entry is permitted.

For staging, passing an empty list turns the middleware off.